A team that runs Claude Code on Amazon Bedrock and wants to monitor its usage can find detailed guidance written for that platform on GitHub. The place to look is `assets/docs/MONITORING.md` inside the `guidance-for-claude-code-with-amazon-bedrock` repository under `aws-solutions-library-samples`. That guide goes by the title "Claude Code Monitoring Implementation (Amazon Bedrock)".